Storing data outside the US affects plans to manage Claude's service secrets from code. An organization set up that way can neither add a credential to a Claude Tag Bundle nor update one through the Claude Tag API, the beta for Claude Enterprise organizations. It is one example of what are called organizations with restricted changes.